# Decision guide: choosing the primary efficacy model

In Step 4 of Anthropic's clinical-trial-protocol skill (anthropics/life-sciences), the model written into Section 9.4.2 of a protocol depends on the scale of the primary endpoint.

**Is the endpoint continuous?** Use analysis of covariance (ANCOVA):

```
Y = Treatment + Baseline_Value + Age + Sex + [Stratification_Factors] + Error
```

Report least squares means, the treatment difference, a 95% confidence interval (CI), a two-sided p-value and the effect size.

**Is the endpoint binary?** Use logistic regression:

```
logit(P[success]) = Intercept + Treatment + [Covariates]
```

Report the odds ratio with its 95% CI, a p-value from a Wald or likelihood ratio test, the risk difference and the relative risk. The listed alternative is a chi-square test, with Fisher's exact test used if counts are below 5.

**Is the endpoint time-to-event?** Use Cox regression:

```
h(t) = h0(t) × exp(Treatment + [Covariates])
```

Report the hazard ratio with its 95% CI, the p-value, Kaplan-Meier curves, a log-rank test and the median time-to-event.

**Do the assumptions hold?** The skill's general statistical approach names a check for each assumption. Normality is examined with the Shapiro-Wilk test and Q-Q plots. Homogeneity of variance, meaning similar spread across groups, is examined with Levene's test. Proportional hazards, the assumption behind the Cox model, is examined with Schoenfeld residuals. If an assumption is violated, the plan turns to transformations or nonparametric tests.